**`organization_sharing_change` on folder move activities**

`organization_sharing_change`, a field of the `claude_artifact_folder_moved` activity in the Claude Compliance API feed (`GET /v1/compliance/activities`), compares the highest access level that any folder containing the moved folder, directly or indirectly, gave the whole organization before and after the move. Its values are `gained` (none before, some after), `lost` (some before, none after), `raised` (higher after), `lowered` (lower after) and `unchanged` (the same, or none gave any); `unspecified` is also listed. The field follows saved sharing, which can differ from who can open the folders, for example while organization-wide sharing is turned off. It ignores the moved folder's own sharing and is absent when undeterminable.